**Q: What happens in the steps called refine_2, refine_3 and so on in a math-proof `siege` run?**

Those are revision steps for the draft proof, run in order under the REFINE BRIEF of the `siege` skill in the math-proof Claude Code plugin. The judge, the sub-agent directing the attempt, is given one job in each: make `proof.md` strictly better. The brief names three ways of doing it. The judge re-derives the weakest steps of the argument, hunts for errors as a hostile referee would, and uses python3 to check every concrete computational claim it relies on.